To get a sophisticated design when asking Claude to build an interactive app, a person should say what look they are after as well as which features they need. A prompt might compare the app to a beautiful, high-end boutique or ask that every visual detail feel curated. Giving Claude this kind of direction about the desired aesthetic makes the outcome dramatically better for ambitious designs.